**Claude Code 2.1.327 compared across environments**

Some changes in Claude Code 2.1.327 apply only in one environment. The table sets four of them side by side.

| Environment | What is affected | Behavior from 2.1.327 |
|---|---|---|
| VS Code extension | Explorer's right-click menu | "Claude Code: Add to Chat" @-mentions the selected files and folders in the chat |
| VS Code extension | @-mention file search | Faster in large workspaces when `rg` is on the `PATH` |
| Claude in Chrome | File uploads | Some credential files are refused |
| Terminal sessions on Amazon Bedrock, Google Vertex AI and Microsoft Foundry | Subagent progress summaries | Written from short notes, not the whole conversation |
| Anthropic-hosted cloud sessions | A repository's settings | More flag and plugin delivery settings are ignored |

Each environment comes with a consequence worth knowing. In VS Code, search results for @-mentions now rank much as they do in the terminal, and the search has less tolerance for typos. In Claude in Chrome, a user who needs a refused credential file on a page has to attach it to the page personally.

On the three cloud providers, the switch to short notes means the summaries use far fewer tokens. The change is stated for terminal sessions.

In cloud sessions hosted by Anthropic, one variable has a specific limit. A repository's `CLAUDE_CODE_DISABLE_NONESSENTIAL_TRAFFIC` now acts at most as `DISABLE_TELEMETRY`.